A medical writer wants to match each checked statement back to the exact sentence in a forecast report, and he worries that reworded versions would make the search hard. The Clinical Trial Forecast skill in Anthropic's anthropics/life-sciences repository fixes the format in its claim-extraction prompt, the instructions Claude follows when listing a report's headline claims.

The prompt asks for one entry per checkable claim. Each entry holds four things about the original text: the verbatim wording in `claim`, the surrounding 1-2 sentences in `context`, the name of the report section, and the kind of claim. The instruction on wording is direct: "Do not paraphrase." The writer can therefore expect the text in `claim` to be the report's own words, with `context` showing what stood around them.